**No `mcp-proxy listening` line after recreating containers. Claude Enterprise MCP tunnel, Docker Compose. First move?**

Pull the host out of service before you debug:

```bash
docker compose stop tunnel-client
```

With the tunnel client stopped, this host takes no requests. Next, correct the error. Then rerun the complete stop-and-recreate command from the install's deployment directory, not just part of it:

```bash
docker compose stop tunnel-client &&
  docker compose up -d --force-recreate mcp-proxy tunnel-client &&
  sleep 5 && docker compose logs mcp-proxy
```

Look again for `mcp-proxy listening` in the output. Once it appears, confirm that `docker compose logs tunnel-client` shows `relay authenticated` and has no `at capacity` line.